`claude -p` and the Claude Agent SDK don't always spend monthly API credits. When you're signed in with your Claude plan rather than using an API key from the Claude Console organization linked to it, their usage counts against your plan's usage limits. The monthly API credits that come with Max, Ultra, and Team plans are not drawn on in that case.